Usage-tier rate limits and spend limits, both set at the organization level, apply to Claude Managed Agents (beta) together with the feature's own endpoint limits. Those endpoint limits are 300 requests per minute for create operations and 1,200 requests per minute for read operations, each per organization. The endpoint numbers are therefore one layer of limits, and the organization's spend and usage-tier limits are another.